**Matching rules for `allowed_hosts` and `allowed_domains` entries**

`allowed_hosts` (on a `limited` environment) and `allowed_domains` (on a web tool) read entries differently in Claude Managed Agents (beta).

- `example.com` in `allowed_hosts` matches that host alone, so `www.example.com` is excluded.
- `*.example.com` in `allowed_hosts` matches every subdomain and leaves out `example.com`.
- `example.com` in `allowed_domains` matches `example.com` plus every subdomain, and no other domain.